Ship captains' logbooks, digitized by a maritime archive, vary from two pages to several hundred. Before asking Claude to index one, the archive's Java tool needs to know how big the input is, and so far the developer has sent the full request and looked at the result afterward.

Token counting in the Claude API answers the size question directly. With the Java SDK, build a `MessageCountTokensParams` that names the model and holds the messages, pass it to `client.messages().countTokens(...)`, and read `.inputTokens()`, which returns a `long`.

```java
import com.anthropic.models.messages.MessageCountTokensParams;

long tokens = client.messages().countTokens(
    MessageCountTokensParams.builder()
        .model("claude-opus-5-6")
        .addUserMessage(logbookText)
        .build()
).inputTokens();
```

The parameter class is `MessageCountTokensParams`, a separate type from the `MessageCreateParams` used to generate a reply. With `tokens` in hand, the tool can decide whether to split a long logbook before sending it to `claude-opus-5-6`.